Which constant names message content in Claude API Ruby SDK v2 (API version `2026-10-21`) depends on the role and on whether the code is beta. References to the `Role` enum modules are still valid and can stay.

```ruby
Anthropic::MessageContentParam
Anthropic::SystemMessageParam::Content              # system message
Anthropic::Beta::BetaMessageContentParam
Anthropic::Beta::BetaSystemMessageParam::Content    # beta system message
Anthropic::Beta::BetaSystemMessageParam::ClearAt
```

The first pair takes over from `MessageParam::Content`, the second pair from `BetaMessageParam::Content`, and the last line from `BetaMessageParam::ClearAt`.